**Q: The cursor my MCP server dependency returns looks like base64. Can my client decode it, bump the number inside, and skip ahead a few pages?**

No. Model Context Protocol (MCP) clients MUST treat pagination cursors as opaque tokens. That rules out making assumptions about the cursor format, and it rules out attempting to parse or modify a cursor. A value such as `eyJwYWdlIjogM30=` may look decodable, but your client must not rely on that appearance. Take the `nextCursor` string from the list response and send it back exactly as received in `params.cursor` of the next request. To reach later results, follow the cursors one page at a time.